**Where the one-time relay credential for an MCP tunnel appears**

Creating a tunnel in the Model Context Protocol (MCP) tunnels beta started returning a one-time relay value in the create response as of Anthropic TypeScript SDK 0.130.0, dated 2026-09-30. The field that carried it was `token`. Tunnel also picked up an object in that release which callers could read but not set, and its name was `transport`.